**`AnthropicBedrock` region fallback: Python compared with TypeScript**

`AnthropicBedrock` is the name of Anthropic's Amazon Bedrock client in both the Python and TypeScript SDKs, but the two versions handle an omitted region differently.

| | Python (no `aws_region`) | TypeScript (no `awsRegion`) |
| :-- | :-- | :-- |
| Environment variables | `AWS_REGION` / `AWS_DEFAULT_REGION` | `AWS_REGION` |
| Next step | Region of the boto3 session or AWS profile | None |
| Reads `~/.aws/config` | Yes | No |
| Nothing found | Raises `ValueError` | Uses `us-east-1` |

Setting the region in the constructor avoids both fallback paths.